**Q: I'm about to enable `toolDetails` for Cowork monitoring. That's just the tool arguments, right?**

It covers a bit more than that. `toolDetails` is one of Cowork's content capture categories, which decide what content OpenTelemetry events carry on Team and Enterprise plans. It covers three things:

1. The arguments a tool was called with, in `tool_input` and `tool_parameters`. These include shell commands, file paths, URLs, and search patterns.
2. The text of a failed tool's error message, in `error` on the tool result event.
3. The classifier's rule name, in `classifier_category` on the tool decision event. This is the built-in rule that the Auto mode (**Automatically approve**) classifier names when it blocks a call, such as `"data_exfiltration"`. Claude Desktop 3.1623.0 and later send that attribute.